**Amazon Bedrock and Agent Platform for self-hosted runners**

Amazon Bedrock and Google Cloud's Agent Platform (formerly Vertex AI) can serve the model requests of a Claude Code self-hosted runner, the process that executes cloud sessions on your infrastructure. Sessions then call the model in your cloud account with your cloud credentials. The runner still polls Anthropic for sessions, and each session still sends its event stream, carrying prompts, responses, and tool results, to `api.anthropic.com`. The plan requirement and the Zero Data Retention exclusion for self-hosted environments still apply; the feature is in public beta on Team and Enterprise plans.